A provider's files in the Claude for Financial Advisors plugin, kept under `providers/`, are read on three occasions and at no other time. They are read whenever a skill reads that provider, shows a source the provider cited, or shows what the provider offers once connected. This sets them apart from the shared passages in `partials/`, because nothing in `providers/` is attached when a skill loads.